Priya maintains a payments service written in Go and works in Claude Code most of the day. She wants Claude Code to have the kind of language-aware help for Go that comes from a dedicated tool, and she wonders whether an add-on exists for that.

The Claude plugin marketplace lists one called Go LSP (gopls). Its one-line description reads "Go language server for code intelligence and refactoring". The plugin integrates gopls, which is the official Go language server, into Claude Code for Go development. That fits Priya's need on both counts: the tool behind the plugin is the official one for Go, and the place it runs is Claude Code, where she already works. She can find the listing at https://claude.com/marketplace/plugins/gopls-lsp.